**Q: With Anthropic's example internal-comms skill, if I ask for a format it has no guideline for, it just tells Claude to guess at the format, right?**

No. The internal-comms example on Anthropic's Agent Skills page, a skill for writing company communications, says that if the communication type doesn't match any existing guideline, Claude should "ask for clarification or more context about the desired format." The normal procedure in its SKILL.md instruction file has three steps. Claude is told to identify the communication type from the request, load the appropriate guideline file from the `examples/` directory, and follow the specific instructions in that file for formatting, tone and content gathering.